A signature on a request bound for a cloud platform stays valid when Anthropic PHP SDK middleware (your code around each HTTP request) alters that request, since the SDK has not yet signed it at that point. The order is your change first, then token refresh and signing or authorization. Should the middleware send follow-up requests, the signing is repeated for every send. The place in the chain where the SDK does this work is the innermost `$next`, within the closure that finally sends the request.